One team's AI trial went well, and now a learning and development manager at a global biopharma company is fielding requests from five other departments. She needs to know how a small success is supposed to reach the rest of the company.

Anthropic's three-step approach to AI adoption in life sciences ends with a step for this, called "Scale impact." Successful pilots expand across the business through two means: structured rollout programs and centers of excellence. The condition is that the pilots succeeded, since those are the ones that the step carries forward.

As set out in Anthropic's Enterprise AI Transformation Guide for Life Sciences, this third step follows "Lay the foundation" (strategy, stakeholder alignment, and governance) and "Launch a pilot." To follow it, she would answer the five requests through a structured rollout program and a center of excellence.